Two new data paths, not a new trust boundary, were what Box's security team had to review when the company added file generation through Anthropic's Skills API. Those paths were file upload and file download. Anthropic's case study reports that skill code executes in short-lived containers lasting only minutes, and that the agreement Box already had with Anthropic contractually ensures customer data isn't used for training. These are the terms under which the Box Agent creates documents.